**`gateway.replicaCount` and the client total of an MCP tunnel**

`gateway.replicaCount` is chosen for each cluster in the Helm chart of a Claude Enterprise MCP tunnel, and it is 2 by default. Each pod counts as one tunnel client, as does each Docker Compose host, including an added one. The tunnel runs at most three tunnel clients across all of its installs. A cluster left at the default therefore leaves room for one more client, such as one added Docker Compose host.